**What does it mean when a runner is "lost"?**

*New to operating this. A Claude Code session was already running on one of our machines, then our spawn hook was called for it with `runner_lost`.*

The runner is the process on your infrastructure that executes the session. In a Claude Code self-hosted environment (public beta on Team and Enterprise plans), `runner_lost` in `CLAUDE_RUNNER_SPAWN_REASON` means the runner that held the session stopped reporting to Anthropic, deregistered, or was deleted.

Find what stopped that runner or cut it off from Anthropic. Candidates include a node eviction, an out-of-memory kill, a spot reclaim, or your own rollout or scale-down. Your `spawn-runner` hook should start a runner for the request as it would for any other value. The variable requires Claude Code v2.1.318 or later on the orchestrator.